**I'm in auto mode with the sandbox auto-allow setting on, and every single Bash command asks for approval. Wasn't the classifier supposed to handle these?**

You probably have a bare `Bash` ask rule. In Claude Code auto mode, where a classifier reviews actions in your place, `sandbox.autoAllowBashIfSandboxed` doesn't approve commands. The sandbox therefore doesn't stand in for the whole-tool prompt, and a bare `Bash` ask rule applies to every Bash command. This behavior requires Claude Code v2.1.345 or later.

To hand the decision to the classifier, delete the rule, or narrow it to the specific commands you still want to be asked about. For example, replace `Bash` with `Bash(git push *)`.